# Troubleshooting: Claude Code won't start because of the working directory

**Symptom.** You type `claude` and it quits with exit code 1 before a session opens. The output is one of these two lines:

```text
The current directory no longer exists (it was deleted or moved). Start Claude Code from an existing directory.
error: The current working directory was deleted, so that command didn't work
```

**Cause.** Your shell entered a directory, and afterward something deleted or moved it. A typical case is a git worktree or a temp directory that a second shell cleaned up. Claude Code is unable to read its working directory, so it stops. Interactive sessions and non-interactive runs such as `claude -p` are affected equally, and the two wordings share one cause and one remedy.

**On older versions.** Before v2.1.239, the same situation crashed Claude Code. It wrote minified bundle source and a raw `ENOENT ... uv_cwd` stack to stderr in place of the readable message.

**Fix.** Move to a directory that exists, such as your home or project directory, and launch again:

```bash
cd ~
claude
```

If someone recreated the directory at the same path, your shell is still attached to the deleted one. Either leave and come back, or re-enter it in place:

```bash
cd "$PWD"
claude
```

**A related message.** When the directory can't be read for some reason other than deletion, such as changed permissions, Claude Code reports the error code instead:

```text
Can't read the current directory (EACCES). Start Claude Code from a different directory.
```

The code in parentheses tells you that the read failed for a different reason than a removed or moved folder.